Can Claude point to the exact passages behind its answers while the feature stays eligible for zero data retention (ZDR) and for HIPAA readiness? It can, with one caveat. The Claude Platform feature that links claims to passages in a supplied document qualifies on both counts, but Covered Models are subject to restrictions on the ZDR side. That feature is citations, used through the Messages API.